**Which key do I need to see trusted device and step-up events in the Compliance API Activity Feed? My key for one organization returns none.**

You need a key for the parent organization. Types such as `trusted_device_enrolled` and `step_up_authentication_failed` are account-level activities: they belong to a member's account, not to an organization, and only a parent organization key returns them. They are recorded for members on domains that the parent organization has verified.

A key for a single linked organization gets copies of sign-ins and sign-outs instead, which are per-organization entries of types such as `user_logged_out`. If your organization has no parent organization at all, it does not receive account-level activities.